**I put `ANTHROPIC_API_KEY` in a `.env` file. Why doesn't the Claude Agent SDK pick it up?**

*The file sits right next to my agent script. I assumed the SDK would read it on startup.*

It won't, because the Claude Agent SDK doesn't load `.env` files automatically. The SDK reads the API key from the environment of the process that runs your agent, and a key that exists only in a file isn't part of that environment.

If you want to keep the key in `.env`, load the file yourself before calling the SDK, for example with the `dotenv` package. Otherwise, set the variable in the shell where the agent runs. On macOS or Linux that is:

```bash
export ANTHROPIC_API_KEY=your-api-key
```